Users on Free, Team, or Enterprise plans have a single way to export data from Claude Cowork's retired Dispatch feature, and the same limit applies to accounts with zero data retention or other compliance restrictions. That route puts a zip file in the Downloads folder and is labeled "Download files" in Claude Desktop. Every plan includes it. An organization with the HIPAA configuration applied is excluded, however, and can't use "Copy to project" either.